Listing everyone in Engineering takes two tables in a SQLite database where `employees` stores a `department_id` and `departments` stores the department name. Claude produced the join for the question "What are the names of all employees in the Engineering department?":

```sql
SELECT e.name FROM employees e JOIN departments d ON e.department_id = d.id WHERE d.name = 'Engineering';
```

The prompt behind that result contained instructions, the schema and the question, and nothing more. It is the basic prompt of the Claude Cookbook's Text to SQL guide, published September 23, 2024, whose code calls the Claude API with the model `claude-sonnet-5-5`.